Drafting his first protocol, a physician-investigator wants to see how comparable studies were built, and he wants to follow the search as it happens. Anthropic's clinical-trial-protocol skill (anthropics/healthcare GitHub repository) tells Claude to inform the user when searching ClinicalTrials.gov and when reviewing trial details. Its format for database queries is:

```
🔍 Searching [DATABASE] for [terms]...
```

From the similar trials it finds through the ClinicalTrials.gov MCP Server, Claude extracts the study design (RCT, meaning randomized controlled trial, single-arm or crossover), the phase, the sample size, primary and secondary endpoints, duration, inclusion and exclusion criteria, the comparator, and status or results. A later step summarizes such findings by design, endpoints, sample size, duration and population to inform the protocol, which the skill labels preliminary.